**Telling work, retries and errors apart in a Managed Agents session**

A status display for a Claude Managed Agents session needs to distinguish an agent at work from one that hit trouble. Active work is announced by `session.status_running`. A failure during processing is reported by `session.error`. When an error is retryable and the session is being scheduled so that the orchestration system can pick it up, the event to look for is `session.status_rescheduled`.